Labor-intensive work appears throughout the software development lifecycle, and one company set out to automate it with AI-powered systems running on Claude. Those systems are known as "Droids." The company behind them, profiled by Anthropic in a customer case study, is Factory, which was founded in 2023 with the goal of making software engineering autonomous.